Prosper Global's CARM process (CARM is the Community Accountability Reporting Mechanism) keeps a person in charge of every severity decision. A trained staff member always checks Claude's output against the original report and either confirms the proposed grade or adjusts it. "Claude never makes the final call," said Nayid Orozco, AI Solutions and Delivery Manager, who added that communities can trust the process because accountability still rests with a person, not a model.